A board game publisher is building a rules assistant on Claude. It searches only a few hundred passages, so disk space hardly matters, but the right rule must come up. The developer asks which number format to request for the vectors to get the most accurate matches.

No extra setting is needed. The vectors are embeddings from Voyage AI (Anthropic has no embedding model), and their data type is governed by the `output_dtype` parameter. Its default is `float`, which returns each embedding as a list of 32-bit (4-byte) single-precision floating-point numbers and gives the highest precision and retrieval accuracy. The integer and binary types exist to save storage, memory, and cost.

In Python, leaving the parameter out yields floats:

```python
import voyageai

vo = voyageai.Client()
result = vo.embed(["Draw two cards."], model="voyage-4", input_type="document")
print(result.embeddings[0])  # 1024 floating-point numbers
```